A developer checking which parts of a Claude Enterprise integration depend on beta features should look at both single actions and whole APIs. Signing a member out everywhere is a beta action granted by `write:members`, and user preferences are beta records readable under `read:compliance_user_data`. At the API level, an Enterprise Admin API key reaches beta functionality whenever it uses scopes for project tags, the IP allowlist endpoints, the Connectors API, or the Claude Code Managed Settings API.